Anthropic's Trust Center holds two security documents about Claude Desktop. The Claude Cowork Desktop Security Architecture Overview gives a detailed treatment of the threat model, sandbox boundaries, and data flows, and you request access to read it. The Claude Desktop Security Overview (Third-party platforms) covers architecture, telemetry, and controls specific to Claude Desktop on third-party (3P), the deployment mode that routes inference through a provider the organization configures.